A developer at a property-management firm already has a test set for her tenant-request assistant. The score has stalled, and she is tired of editing instructions by hand, rerunning the tests and guessing at the next edit.

The Claude API skill `/claude-api hillclimb` addresses that loop. As Anthropic described it in its October 22, 2026 article on folding subagents, the skill can iteratively improve an app against an existing eval, meaning a set of test tasks that measures how well the app performs. The article notes that it can also be used on an agent's system prompt, so the assistant's main instructions are a valid target. The condition is that the eval must already exist. Her test set satisfies that; a team without one could first use `/claude-api build-eval`, which can help create a first end-to-end set.